What string identifies the model of an agent that Terraform defines on Amazon Bedrock? For Claude Managed Agents on Amazon Bedrock, managed through the beta Anthropic Terraform provider with `platform = "bedrock"`, a valid example is `us.anthropic.claude-sonnet-5-5`. A value of that kind, written out in full with its `us.anthropic.` beginning in this example, is called an inference profile ID.